The custom data retention setting of an Enterprise organization has limits that still apply with the new unified Claude experience (Chat and Cowork unified). It doesn't cover Cowork history stored on a member's computer. It also doesn't cover transcripts and memory kept by Claude Code, including Claude Code on the web, by Claude Tag, or by other products outside chat and Cowork.